**Is programmatic tool calling an Opus-and-Sonnet-only thing, or do Fable, Mythos and Haiku get it too?**

All three families have supported models. Programmatic tool calling lets Claude write code that calls your tools inside a code execution container, and beyond the Opus and Sonnet lines it works on:

- Haiku: claude-haiku-5-5
- Fable: claude-fable-5-2, claude-fable-5-1, claude-fable-5
- Mythos: claude-mythos-5-2, claude-mythos-5-1, claude-mythos-5, claude-mythos-preview

Claude Haiku 4.5 is the exception to remember: it accepts `code_execution_20260120` and later tool versions but doesn't support the feature. On every supported model, the code execution tool must be version `code_execution_20260120` or later.